Either stay on the model that wrote the reasoning, or let an older model answer some turns without it: a multi-model Claude application with preserved thinking has these two choices. Consider a support bot that sends simple follow-ups to an older model unable to read the newer model's `thinking` blocks. Pinning the conversation keeps the reasoning in use but gives up that route, while keeping the route gives up the reasoning on those turns. This trade-off is the decision behind a `model_binding_mismatch`.